**Q: My agent talks to a remote MCP server, and keeping a connection open all day isn't practical. Can the server call me when something happens?**

Yes, through webhook mode, which is designed for remote servers where a long-lived connection is impractical. In the MCP Events extension (SEP-3415, created 2026-10-05, for protocol revision `2026-07-28` and later), the client calls `events/subscribe` to register an `https` callback URL. The server then POSTs signed events to that URL as they occur.

Two conditions apply. The event type must include `"webhook"` in the `delivery` field returned by `events/list`. The subscription also has a TTL (a negotiated lifetime), so unless the server granted no expiry, your client has to call `events/subscribe` again before the TTL runs out.